**Q: Claude Code printed "gh couldn't tell me about a pull request here" when I ran `/ship`, with some extra text in parentheses. How do I find out what actually broke? We're on GitHub Enterprise, if that matters.**

Read the words in parentheses first, because they say what failed. `/ship` and `/steward` use the GitHub CLI, `gh`, to reach GitHub, and you can see the error from `gh` itself in your shell:

```bash
gh pr view
```

GitHub Enterprise can matter. One cause of this message is that none of your checkout's remotes is on a GitHub host that `gh` is signed in to. For an Enterprise server, sign in to that host, replacing `HOST` with its hostname:

```bash
gh auth login --hostname HOST
```